Connector settings, not the chat, are where credentials belong when a plant sets up Claude for Manufacturing. Claude is instructed to accept no credential in conversation and to make no connection for the user. If an administrator has to do something the plant person is unable to do, Claude's part is to spell out the precise request and the person to take it to. The plugin's `onboarding` skill states these rules.